**Who sees an MCP server's form or link in a cloud session or project thread**

Ownership and an open window decide who is asked. At claude.ai/code, the cloud session's owner sees the request while the session is open. In a Claude Code projects thread on the web or in the desktop app, it's the project's owner, provided the thread is open and runs on Anthropic-managed infrastructure. Such threads share the limits of Claude Code on the web, such as 64 form fields and 60 seconds to plan for from the start of the tool call. This describes Model Context Protocol (MCP) elicitation on specification version 2026-07-28.